Win-loss transcripts can be searched, listed and retrieved from Claude with `klue-content_search_win_loss_transcripts`, `klue-content_list_win_loss_transcripts` and `klue-content_get_win_loss_transcript`. The same three operations exist for win-loss reports, under the names `klue-content_search_win_loss_reports`, `klue-content_list_win_loss_reports` and `klue-content_get_win_loss_report`. Each of these names carries the prefix `klue-content_`, and all six tools come with Klue, the connector that the Claude marketplace lists for competitive intelligence, win-loss and deal support.